Kenji, a mobile developer, has two plugins called `lint-helper` from two marketplaces, and only one set of hooks seems to work. He has been adding print statements to the hook scripts to work out which copy is live.

Claude Code can tell him directly. In his session he runs `/plugin` and opens the **Errors** tab. The copy whose hooks were left out has a note there, and the note names the copy that holds the name, which is the one whose hooks run. The same note appears in the details of the left-out copy, so he can check either place.

The note requires Claude Code v2.1.296 or later, so Kenji should confirm he is on such a version before relying on it. This applies when both plugins are installed and enabled, share a manifest name, and come from different marketplaces.